**Versioning in `/demand-draft`**

The `/demand-draft` skill, which drafts demand letters in the litigation-legal plugin of Anthropic's claude-for-legal repository, writes each letter to a numbered file in the form `draft-v[N].docx`. Its versioning rule tells Claude never to overwrite a draft that has been sent. A revision made after sending goes into a new version, such as `draft-v2.docx`. The skill's stated reason is that the history of sent versions is itself the record of what the counterparty received.